Asking Claude a single question from Python takes one call in the Anthropic Python SDK. Put the question in a dictionary whose `role` is `"user"` and whose `content` is the text, wrap that dictionary in a list named `messages`, and choose a model and a `max_tokens` value, here `claude-opus-5-6` and 16000. The Claude API call that receives all of this is `client.messages.create`.

```python
import anthropic

client = anthropic.Anthropic()
messages = [{"role": "user", "content": "What is the capital of France?"}]
response = client.messages.create(
    model="claude-opus-5-6", max_tokens=16000, messages=messages
)
```